Counting how often colleagues log in seemed easy to a developer on a film studio's subtitling team, but her report shows zero sign-ins although other events arrive. The team's Claude Console organization has Enterprise Frontier Safeguards (EFS) and sits as a linked organization under the studio's Claude Enterprise parent organization.

The gap comes from who owns those events. Member sign-ins and group changes belong to the parent, and the Compliance API does not record the parent's activities while the parent's own Compliance API is off. Activity missed during that time cannot be recovered later.

Turning on the Compliance API at the parent changes two things. Recording starts for every linked organization, not only the subtitling team's. A key for the parent organization can also then read the subtitling organization's activities, including those recorded before the parent turned it on.